After one evening of experiments, a graduate student in public policy has a single prompt that shortens government contracts, and she does not know what to try next.

She can follow the order of the Claude Cookbook guide "Summarization with Claude" (published August 7, 2024, with code in Python). After setup and data preparation, its techniques progress in this sequence:

1. Basic Summarization
2. Multi-Shot Basic Summarization
3. Advanced Techniques
4. Summary Indexed Documents, an advanced RAG (retrieval-augmented generation) approach

Evaluations and Iterative Improvement come after those four stages, and the guide ends with Conclusion and Best Practices. Her single prompt corresponds to the first stage, so multi-shot basic summarization is the next one to work through. Once she has tried the later techniques, the evaluation stage gives her ways to judge summary quality before she refines her approach.